To avoid `jti_reused`, the Workload Identity Federation failure for a JWT presented twice, a workload that fetches its own identity tokens should ask its identity provider for a new JWT on every exchange. Caching one JWT and resubmitting it does not work, because tokens with a `jti` claim can by default be exchanged for a Claude API access token only once. Retry loops are the usual source of reuse, so fetch the JWT inside the loop, once per attempt.